**Q: How accurate was the Claude Cookbook content policy enforcement pipeline? Numbers, please.**

In the committed full evaluation run of the Python notebook "Content policy enforcement with Claude", 22 of 22 decisions matched the expected label (100%). The split was 10/10 for `ad_creatives`, 6/6 for `product_listings` (marketplace listings) and 6/6 for `ugc` (community comments and reviews). In that pipeline, Claude extracts fields and a model-free rule engine decides, so the score mostly measures extraction, the only nondeterministic stage.

By default the notebook runs 2 samples per domain; set `RUN_FULL_EVAL=1` in your environment to run all 22. Every sample, brand and policy is synthetic, and the rules illustrate the pattern only. Don't treat them as compliance guidance.